An ebook publisher's release tool accepts only a title ID, refuses titles that an editor hasn't cleared and sends files only to retailers on a stored list. The developer wonders whether a hostile email in the agent's inbox can still do harm.

It can. The agent uses async tools on the Claude Messages API, where Claude keeps calling tools after a slow call is answered with `status: "running"`. Tool output can't get past the checks in the publisher's code, but it can change which approved step or listed value Claude uses, and when. A planted message might push one cleared title ahead of another or steer it to a different listed retailer. To lower that remaining risk, though not remove it, treat all tool output as untrusted, keep it in `tool_result` blocks, say where third-party text came from and escape its angle brackets.